The browser use tool lets Claude navigate webpages, read them, and interact with them. Its counterpart, the computer use tool, works at the level of a desktop: Claude receives screenshots and acts with the mouse and keyboard. Anthropic's Python and TypeScript SDKs can run each tool through a toolset class, the browser toolset or the computer toolset, both of which are in beta.